**How do I cut token use on search-heavy Claude requests?**

*Our research feature burns a lot of tokens with `web_search_20250305`, and most of what comes back looks off-topic. Any way to slim it down?*

Move to a version with dynamic filtering. The basic tool you're using places every search result in Claude's context window, the text the model reads for the request, whether or not it bears on the question. Starting with `web_search_20260209`, Claude writes and runs code that sifts the results first, and only the relevant portion enters the context window. Requests that search heavily consume fewer tokens as a result. Change the tool's type:

```json
{"type": "web_search_20260318", "name": "web_search"}
```

Dynamic filtering needs a Claude 4.6 or later model, or Claude Mythos Preview.